Remote Control in Claude Code is a local process, and the phone or browser only provides a window into it. The session goes offline when the terminal is closed, when the Desktop app or VS Code instance running it is quit, or when the `claude` process is stopped some other way, and it stays offline until you bring it back. If `claude` runs in a terminal on a remote machine, start it inside `tmux` or `screen` so that it keeps running after you disconnect from SSH.